**Showing the work behind a grading proposal**

A reviewer who sees only the final scoring rules for a Claude-powered app can't tell a deliberate omission from an oversight. If tone isn't graded, was that decided or missed? The doubt disappears when the proposal shows its work: what went in, what was weighed and set aside, and a short reason. A reviewer who disagrees with an omission simply restores the item. For this reason an eval rubric proposal documents its excluded criteria along with the included ones.